For a music library organizer, a developer wrote a loop that reads each action Claude requests, forwards it to a local Model Context Protocol (MCP) server, and sends the answer back. The loop also redefines every server tool by hand.

Two beta pieces of the Anthropic TypeScript SDK replace that code. `mcpTools()` converts the server's tools to Claude API types. `anthropic.beta.messages.toolRunner()` passes the inputs that the model generates into the right tool and returns the result to the model. List the tools on a connected MCP client, here `mcpClient`, and give `mcpTools` both the list and the client:

```typescript
import { mcpTools } from "@anthropic-ai/sdk/helpers/beta/mcp";

const anthropic = new Anthropic();

const { tools } = await mcpClient.listTools();
const finalMessage = await anthropic.beta.messages.toolRunner({
  model: "claude-opus-5-6",
  max_tokens: 1024,
  messages: [{ role: "user", content: "Use the available tools" }],
  tools: mcpTools(tools, mcpClient)
});
console.log(finalMessage.content);
```